The transcript viewer that a retailer's internal tools team is designing has a panel for Claude's reasoning, a gallery for pictures, and a "human" badge on every user turn. Its data comes from the Compliance API for Claude Enterprise organizations, through the messages endpoint for remote sessions (`/v1/compliance/apps/sessions/remote/{session_id}/messages`), a family that includes sessions running in Anthropic-managed cloud environments.

Three parts of the design need to change. Thinking blocks and images are not included in a remote session transcript, so those two panels would stay empty. A message whose `role` is `user` is not always from a person, so the badge would sometimes be wrong. The viewer also cannot describe itself as everything Claude saw, because the transcript does not include every message that Claude received. It can show user prompts, assistant responses, and tool calls and results.